The Bedrock edition of Anthropic's Prompt Engineering Interactive Tutorial has contributing guidelines that suggest browsing existing issues to find something to work on. According to the guidelines, the projects by default use the default GitHub issue labels: enhancement, bug, duplicate, help wanted, invalid, question and wontfix. Of these seven, issues marked 'help wanted' are called "a great place to start."